When nobody reviews Claude Code's tool calls ahead of execution, the container's network policy determines which destinations a session can reach. Narrowing outbound traffic, for example to only the domains Claude Code needs, reduces the reach of a session that bypasses permissions. The situation arises when a dev container runs Claude Code with `--dangerously-skip-permissions`, since that flag removes the review step. Set up egress restrictions on the container whenever the flag is in use. They limit network access, while files in the bind-mounted workspace remain editable by Claude.